While writing the operations runbook for a game studio's player-support agent, a developer reaches the line "who looks at flagged conversations?" and assumes the answer is someone at Anthropic. The agent's workspace uses the studio's own bucket under Enterprise Frontier Safeguards (EFS), the beta Zero Data Retention offering for eligible organizations using Claude's most capable models.

Under EFS the answer is the studio itself. Anthropic Human Review is always off there. Detection still happens: automated safety monitoring, run by Anthropic, finds flagged cases, which are called Safety Cases. The human step that follows belongs to people in the customer's organization, and reviewers at Anthropic don't perform it.

The runbook should therefore split the work in two. Anthropic runs the automated checks, and named people at the studio review the Safety Cases that those checks produce.